While writing a dashboard, a data analyst at a logistics firm needs to know what kind of information is in the tracing records that his company exports from Anthropic, so that he can plan which panels to build. A colleague points him to the Anthropic Terraform provider.

Its `anthropic_telemetry_destination` data source describes an OpenTelemetry destination: an OTLP/HTTP endpoint that receives spans from the workspaces it covers. Inside the read-only `traces` attribute, the field `traces.content_mode` is a String that says what the exported spans contain. It has two available values, "metadata_only" and "content". The analyst asks the infrastructure team to read the destination by its `destination_id` (`tdst_...`) and report which of those two strings `traces.content_mode` holds. The field is read-only in the data source, so it reports the setting and does not set it.